With default permissions, Claude Desktop's local Microsoft 365 connector lets Claude read the signed-in user's profile and online meetings, read mail and calendar events (shared mailboxes and shared calendars included), and find meeting times. It can also read the OneDrive and SharePoint files, SharePoint site content, and Teams chat messages that the user can access. These abilities come from the standard read scopes, which are the Microsoft Graph permissions requested when no `scope` field is set. One more member of that set, `offline_access`, exists so that tokens refresh without prompting the user again.